An unattended Claude Code job that Mei started for a data cleanup has lost its connection to an MCP server named `warehouse`. She only wants to restore the link and would prefer not to open the whole session for that.

The job is a background session, which runs with no interactive terminal of its own. Sending plain `/mcp` won't do, because the settings list is a dialog and is refused while no terminal is attached. The subcommands that name a server work without that dialog. From the peek panel, Mei sends:

```text
/mcp reconnect warehouse
```

The same route accepts `/mcp enable <server>` to turn a server on and `/mcp disable <server>` to turn one off. The authentication actions in the MCP server menu are different: they respond with a message until she attaches to the session.